**Is there a way to allow only people with our company email addresses to link a Claude account for Claude Tag?**

Yes, on Enterprise plans where your organization belongs to a parent enterprise organization. An Owner can turn on **Restrict to your verified domains**, located in the **Access** group on the **Slack** page's **Advanced** tab. The check uses the enterprise's verified domains, which every organization under the enterprise shares. A Slack user whose profile email isn't on one of those domains can't link a Claude account to this organization, and the sign-in is refused.

Be aware of a wider effect: turning the toggle on in any one organization also stops Slack users on a verified domain from linking a Claude account to any organization outside the enterprise.